Mei maintains an open-source project and is adapting a demo coding agent. She wants to list herself and a co-maintainer as approvers, and she wonders whether the fixed label names in the polling workflow must be replaced too.

In Anthropic's archived riv2025-long-horizon-coding-agent-demo repository, the `poll-and-trigger` job of `issue-poller.yml` reads `AUTHORIZED_APPROVERS` from a GitHub Actions repository variable:

```yaml
${{ vars.AUTHORIZED_APPROVERS }}
```

The value is a comma-separated list of GitHub usernames. The example in LEARNINGS.md is `githubuser1,githubuser2`, so Mei sets the variable to the two usernames and leaves the workflow file as it is.

The labels `agent-building`, `agent-complete` and `tests-failed` are hardcoded strings. LEARNINGS.md calls them intentional constants and says they are not deployment-specific values, so a fork has no need to parameterize them.